The Summary is the first part of a review produced with the brand-review skill, which belongs to the marketing plugin in Anthropic's knowledge-work-plugins repository. The skill tells Claude to include three items in it: an overall assessment of how well the content aligns with brand standards (or general quality), a 1-2 sentence summary of the biggest strengths, and a 1-2 sentence summary of the most important improvements.